`client.organization` in the Claude SDKs and `ant organization` in the `ant` CLI hold the Admin API methods that left beta on September 30, 2026. They cover organization info, members, invites, workspaces, API keys, rate limits, service accounts, workload identity federation, customer-managed encryption keys, and compliance settings. The releases that introduced these namespaces also keep the beta forms, `client.beta.organization` and `ant beta:organization`.